**Scrolling through SDK autocomplete, I can't find a method that lists a session's workflow runs in Claude Managed Agents. Is it under some other name?**

It isn't there under any name. Claude Managed Agents (in beta, header `managed-agents-2026-04-01`) has no endpoint that lists workflow runs. A workflow run is one execution of a program that the agent writes to run many other agents, and you learn its state from the session's events.

Read the `workflow_run.*` events, either live on the event stream or by listing the session's past events, and keep your own record keyed by `workflow_run_id`. Add an entry when `workflow_run.created` appears, update it on `workflow_run.status_running` and `workflow_run.status_idle`, and close it on `workflow_run.status_ended`. One gap to allow for: a run that paused after an interrupt might still look like it's running.